# Self-test: offering zero data retention to end customers of a Claude product

"End customers" are the customers of a company that builds on Claude. ZDR means zero data retention.

**1. Users of a product can't direct or prompt the model. What does the company do first?**
It checks whether it needs the ZDR terms. Accepting terms and checking end-customer eligibility are the requirements for promptable offerings. In any case, only some companies can offer ZDR, and only on certain models.

**2. Name three platforms where ZDR applies to a workspace.**
Claude Platform, Claude Platform on AWS, and Claude Models on Google Cloud (Anthropic managed).

**3. What can ZDR cover on the remaining platforms?**
On Amazon Bedrock it applies to a whole AWS account. It can cover a whole project on Claude Models on Google Cloud (Google managed), and the whole subscription on Microsoft Foundry.

**4. A company offers ZDR from two organizations that aren't linked in Anthropic's Verification Portal. What are its options?**
It can leave them separate and accept the terms in each. Alternatively, it checks for reasons to wait, links them at https://portal.anthropic.com/linked-accounts, and accepts a single time. The decision deserves care, since the company can't reverse a link itself.

**5. Three AWS accounts serve end customers through Amazon Bedrock. How many need setup, and how does the company learn their current state?**
All three, because setup is per account. AWS might already have enabled ZDR on some, so the company asks its Anthropic account team which ones have it.

**6. Must that Bedrock company accept the terms again?**
Not if it already accepted the version that the Verification Portal shows.